Fold, merge, call as a tool, or keep: each subagent in a multi-agent system receives one of these four verdicts after an initial audit, and the user can fix any mistaken ones before work continues. Changes then happen singly, each with a separate eval run and comparison, and whether one is retained is the user's call. This workflow belongs to the single-agent-loop skill, which ships in Anthropic's single agent loop kit for Claude Code.